**Redirect URI** is a field on the Claude Console form for creating an OAuth app for signing in with Claude (beta). It holds the address that the browser comes back to once sign-in finishes. That address lives either in your product or on your connector's authorization server. Should the product and the connector use different ones, add the other on the app's **Settings** tab and click **Save changes**.